A corporate secretary at a regional utility has a board session on Thursday with several legal items on the agenda. Last quarter she assembled her notes the night before, and two follow-up tasks from the session were forgotten afterwards.

The Legal plugin for Claude has a skill that covers both problems. The meeting-briefing skill prepares structured briefings for meetings with legal relevance and tracks the resulting action items. Its stated uses include preparing for contract negotiations, board meetings and compliance reviews, so her board session falls squarely within them.

She uses meeting-briefing ahead of Thursday to get an organized briefing, and afterwards to keep track of the action items that come out of the session. She passes the briefing to the company's counsel first, since the plugin's listing says that all outputs should be reviewed by licensed attorneys.